"Classify first, deep-read second" is a rule of the bulk document intake step (Step 2) in the Claude for Manufacturing plugin's `onboarding` skill. On the first pass over the files a plant drops in, Claude is to read only a header row or a first page. A full read is reserved for files that route to one of the setup steps. When a file cannot be identified, the skill has Claude put it on the gaps list by name and ask about it in one line.